A board-game café runs a helper that answers rules questions, and it sends the full rulebook to Claude with each question. The developer once measured a rulebook at 20,000 tokens (the small units into which text is encoded for the model) on an earlier Claude model. After a move to a Claude 4.7 model, the unchanged file measures close to 26,000, and the developer hunts for duplicated pages.

The rulebook isn't being sent twice. Claude 4.7 and later models, along with Claude Mythos Preview, use a newer tokenizer, and it turns identical text into approximately 30 percent more tokens than earlier models did. The 30 percent figure is approximate, so multiplying old measurements by 1.3 gives only an estimate. For an exact number, the developer runs token counting on the rulebook with the model that the helper will now use.